**Quick one: do object IDs and tenant IDs differ between v1.0 and v2.0 Entra tokens? Wondering how much of my Anthropic WIF config is version-specific.**

They don't differ. `oid`, `sub` and `tid` hold identical values in both versions, so federation rule matches on those claims stay as they are. For Workload Identity Federation (WIF) with the Claude API, v1.0 changes four items:

| Item | v2.0 | v1.0 |
|---|---|---|
| Issuer URL | `https://login.microsoftonline.com/<TENANT_ID>/v2.0` | `https://sts.windows.net/<TENANT_ID>/` |
| Wizard's **Token issuer** | **v2.0 (login.microsoftonline.com)** | **v1 (sts.windows.net)** |
| Rule `audience` | Audience app registration's client ID | Identifier URI passed as `resource`, such as `api://<APP_ID>` |
| Client ID claim | `azp` | `appid` |

The wizard is **Connect workload** in the Claude Console. A token's `ver` claim tells you which column applies.